**May an MCP tool echo the caller's token?**

No. An agent in a self-hosted Claude Managed Agents deployment reaches an MCP server with a bearer token that the deployment got in exchange for a workload authorization grant (a JWT that it signs). A tool that copied this token into its output would break a setup rule for the server's owner, and so would a server that wrote the token into the description of one of its tools. The rule names both surfaces: tokens are kept out of tool results and tool descriptions.